**Q: A vulnerability finding vanished from our Claude Code Security list. How can I tell whether it was dismissed, fixed, or actually wiped?**

The Compliance API's activity feed (`GET /v1/compliance/activities`) separates status changes from deletion. A finding that was dismissed, restored, marked fixed, or reopened produces `claude_code_security_vulnerability_updated`. A finding that was permanently deleted produces `claude_code_security_vulnerability_deleted`. The activity type therefore tells you whether the finding was wiped, while a dismissal and a fix both fall under the updated type. A third type, `claude_code_security_vulnerability_fix_session_created`, shows that a Claude Code remediation session was created for the finding. It records the creation of that session, and marking the finding fixed is logged through the updated type. Filter on all three with `activity_types[]`.